A crossword-clue generator built on Claude Opus 4.5 gives each request a fixed number of tokens for reasoning. Its author has seen newer projects let the model decide that amount and asks whether a one-line change would do the same.

On Claude Opus 4.5 it would not. Claude 4.5 and earlier models support only extended thinking, the mode with a manual budget, written `thinking: {type: "enabled", budget_tokens: N}`. Adaptive thinking, written `thinking: {type: "adaptive"}`, lets Claude determine when and how much to think, and it is available on Claude 4.6 and later models and Claude Mythos Preview.

Getting adaptive thinking therefore means migrating the generator to a more recent model. Until that happens, the author should keep the existing `budget_tokens` setting. After a migration to Claude 4.7 or later, the field has to go, because the Claude API answers it with a 400 error.